**`plugin_errors` entries**

`plugin_errors` is an array in the report returned by the Claude API's Validate Plugin Marketplace Archive endpoint, with one entry for each plugin that a synchronization into claude.ai would skip entirely. Every entry has `error`, `error_code` and `name`:

```json
"plugin_errors": [
  {
    "error": "error",
    "error_code": "marketplace_sync_plugin_missing_manifest",
    "name": "name"
  }
]
```

Here `marketplace_sync_plugin_missing_manifest` is an example code, and the other two values are placeholders. `error_code` is the value to branch on, and more codes may be added. The endpoint is limited to Claude Enterprise organizations without HIPAA readiness enabled.